A `user.interrupt` event in Claude Managed Agents (beta) has these outcomes, by the state of its target thread:

- Subagent thread blocked on `requires_action`: each pending tool call is closed with the error result "Tool execution was interrupted before completion. Please retry.", and `session.thread_status_idle` is re-emitted with `stop_reason: end_turn`. The model is not sampled.
- Child thread idle with `end_turn` or `budget_reached`: the interrupt is a no-op.
- Terminated thread: the request returns a 400 error.